A crossword-clue generator has an inventory spreadsheet with a row for every place its data lives. One row reads "safety scan records, held by Anthropic, not under our key," and the developer has filled in the contents column with "copies of chats?"

That guess is wrong. The product runs on Claude Platform with a customer-managed encryption key (CMEK), and the row describes safety screening metadata. Anthropic retains this metadata under Anthropic-managed encryption, outside the CMEK key. It is made up of records derived from Anthropic's automated safety scans, with pattern identifiers and match indicators as examples, and conversation content is not part of it.

The contents column should read "derived scan records such as pattern identifiers and match indicators; no conversation content." A second note belongs beside it: the metadata stays readable after the key is revoked.